**Palette of the dark Claude button**

The dark Claude button, one of two permitted variants for sign-in and Linked billing in Claude Platform OAuth (in beta, so subject to change), has these fixed colors:

| Part | Color |
| --- | --- |
| Background | `#141413` |
| Text | `#FAF9F5` |
| Border | `#73726C` |
| Background on hover | `#262624` |
| Logo | `#D97757` |

Only the logo color is shared part for part with the light button.